**Q: Checking my understanding: if I hide the passcode with `customize.meetingInfo` in Zoom's Web Component View, that's only a display change and the meeting's security stays as it was?**

That's correct. In Component View, the npm version of the Zoom Meeting SDK for Web, `customize.meetingInfo` controls which "meeting info" fields are displayed: topic, MN, passcode and invite. You set it in the `customize` object passed at initialization:

```js
client.init({ customize: { ... } })
```

The Component View UI customization reference in the Zoom plugin for Claude marks the limit as important. The option controls what the SDK UI displays, and it does not change the meeting's underlying security settings. Hiding the passcode field takes it out of the displayed meeting info while those settings stay the same.